# Worked example: read-only access to GitHub Enterprise Server from Claude Desktop on third-party inference

A company runs GitHub Enterprise Server at `https://github.example.com:8443`. It wants Claude to read repositories, issues and pull requests without changing anything.

**Connector.** GitHub's hosted remote connector serves github.com only, and `toolPolicy` is its single tool control. The company needs the local connector: setting `server` to `github` in a `managedMcpServers` entry makes Claude Desktop run its built-in github-mcp-server as a local process.

**Address.** The `host` field takes the instance's base URL and requires HTTPS. It would be left unset for github.com, or set to `https://<tenant>.ghe.com` for a GitHub Enterprise Cloud tenant.

**Sign-in.** Claude Desktop 20.10192.0 or later can use a GitHub CLI sign-in, but GitHub CLI can't sign in to an address with a port. The admin therefore registers an OAuth app and sets `clientId`. The app also lets the company limit the token's access and approve or audit Claude's access separately from GitHub CLI.

**Tools.** `toolsets` lists the tool groups to enable, separated by commas; leaving it out gives the bundled server's default toolsets. With `readOnly` set to `true`, write tools are never registered.

```json
{
  "name": "GitHub",
  "server": "github",
  "clientId": "OAUTH_APP_CLIENT_ID",
  "host": "https://github.example.com:8443",
  "toolsets": "context,repos,issues,pull_requests",
  "readOnly": true
}
```

The fields `name` (unique, shown to users in connector settings) and `server` are required in every such entry. Adding `toolPolicy` would set approval locks on individual tools. The server calls the instance from the device, and behind a proxy it uses the proxy that the app resolves for the host serving the GitHub API.